**Q: Does skill-creator's Post-hoc Analyzer hand back a prose report in Markdown? That's what I was planning to parse.**

No, it writes a JSON file. The Post-hoc Analyzer is the agent in Anthropic's skill-creator plugin (`anthropics/claude-plugins-official`) that explains why one skill won a blind comparison, and it saves its structured analysis to the location given in its `output_path` parameter.

The file has six top-level keys: `comparison_summary`, `winner_strengths`, `loser_weaknesses`, `instruction_following`, `improvement_suggestions` and `transcript_insights`. In the agent's template, `winner_strengths` and `loser_weaknesses` are arrays of strings, and `improvement_suggestions` is an array of objects. The other three keys, `comparison_summary`, `instruction_following` and `transcript_insights`, each hold an object.